"Our server has no monitor, so what does Claude look at?" asks an engineer automating a desktop invoice program on a headless machine. She wants Claude to open the program, read its windows and click through them.

With the Claude Platform computer use tool (`computer_toolset_20260801`), her application runs every action in an environment that she controls, so the display is hers to provide. Setting up that computing environment is the first implementation step, and there are two routes: create a virtual display, or connect to an existing one. This typically involves Xvfb (X Virtual Framebuffer) or similar technology.

For the headless server, she starts a virtual display and runs the invoice program on it. Her action handlers, the functions that perform Claude's requests such as `screenshot` and `left_click`, then capture and operate that display. A colleague whose test machine already has a display could connect to that one instead.